Claude Models on Google Cloud (Anthropic managed) uses its own Anthropic organization, created for your Google Cloud project during account setup. An existing Anthropic organization can't be converted into one, and that holds for an organization you use directly with the Claude API too. Plan the move as a cutover to a new organization, and create that new organization first.